**Q: I've restricted repositories in our managed Claude Code sandbox policy, so their sandbox settings are all ignored now, correct?**

Only some are. The restriction (Claude Code v2.1.285 or later, with managed `sandbox.enabled` set to `true`, plus `sandbox.network.allowManagedDomainsOnly` set to `true` or `sandbox.allowUnsandboxedCommands` set to `false`) still leaves a repository's deny entries in force. The repository's `autoAllowBashIfSandboxed` value also applies. That key controls auto-allow, which approves most sandboxed Bash commands without a prompt when it is `true`. To decide this yourself, put the key in your policy:

```json
{
  "sandbox": {
    "enabled": true,
    "allowUnsandboxedCommands": false,
    "autoAllowBashIfSandboxed": false
  }
}
```

With `false`, sandboxed commands follow permission rules and the permission mode.